**`signature` names the producing model**

`signature` accompanies a `thinking` block on the Claude API and identifies the model that produced that block. Two further things are recorded alongside the model: the conversation record and the previous thinking block. On replay, preserved thinking asks whether the model now reading can read blocks from the producing model (the model check), and then whether the conversation before the block is unchanged (the prefix check). The producer differs from the request's `model` field, which is not part of the conversation record.